**Prompt caching on the Anthropic API: a release timeline**

Prompt caching stores frequently used context between API calls to Claude, so that long prompts cost less and respond sooner. It suits applications that send a large body of context once and keep referring to it in subsequent requests. Anthropic's article "Prompt caching with Claude" records two stages in its release.

**Stage 1: public beta.** The article announced that prompt caching was available on the Anthropic API in public beta. Three models supported it at that point:

- Claude 3.5 Sonnet
- Claude 3 Opus
- Claude 3 Haiku

The same announcement put one customer in the spotlight. Notion was adding prompt caching to the Claude-powered features of its AI assistant, Notion AI. Simon Last, co-founder at Notion, said: "We're excited to use prompt caching to make Notion AI faster and cheaper, all while maintaining state-of-the-art quality."

**Stage 2: December 17, 2024.** Anthropic added an update bearing this date. It said that prompt caching was now Generally Available on the Anthropic API. The update also named two cloud platforms, Amazon Bedrock and Google Cloud's Vertex AI, where the feature was available in preview.

As of that update, then, the status depended on the platform: general availability on Anthropic's own API, and preview on both Amazon Bedrock and Vertex AI.